**Tunnel client says `invalid credential`. Claude Enterprise MCP tunnel. Is a new token always the answer?**

Only for one of five causes:

1. **The connect token is another tunnel's.** Replace it. The old token is listed on the other tunnel's page, and you should revoke it only if no install there uses it.
2. **The tunnel ID doesn't match the tunnel's page.** Correct the wrong domain or ID.
3. **The tunnel was archived.** That can't be undone, so create a new tunnel with the Helm or Docker Compose setup.
4. **It's a research preview tunnel for chart 2 or earlier**, marked "This is a beta tunnel". Follow Upgrading from research preview.
5. **Your plan or compliance configuration rules out tunnels.** Contact your Anthropic account team.